**Q: I came across something called Project Artifact in the Claude plugin marketplace. What does it actually do?**

Project Artifact is a plugin that generates a polished, tabbed status page for a project and publishes it as a shareable claude.ai artifact. Publishing goes through the built-in Artifact tool, so the result is a page on claude.ai. The page covers things like the project's overview and success criteria, the sequence of its workstreams, and its next steps.

A new page is private by default. When you want teammates to see it, you share it from the claude.ai viewer.